**New to the Claude API here. How do I tell it not to load one of my tools until it's needed?**

Add `"defer_loading": true` to the tool's definition, next to `name`, `description` and `input_schema`:

```json
{
  "name": "get_weather",
  "description": "Get current weather for a location",
  "input_schema": {
    "type": "object",
    "properties": {"location": {"type": "string"}},
    "required": ["location"]
  },
  "defer_loading": true
}
```

A tool marked this way enters Claude's context only once Claude discovers it through tool search. Include a search tool in `tools` too, for example the server-side `tool_search_tool_regex_20251119`, which Claude 4.5 and later models support. Any tool that lacks `defer_loading` goes into context immediately, with no search involved.